# Questions and answers on registry data in Clinical Trial Forecast

Clinical Trial Forecast is a skill in the anthropics/life-sciences repository whose sub-agents gather ClinicalTrials.gov data to estimate whether a trial will meet its goal. These answers cover its handling rules.

**Why does a search through web_fetch stop after one page?**
Each registry query has a ready-made api_url whose `pageSize` asks for at most as many ids as the group keeps. The run retains no more than that per group, so one page is enough and the skill says not to follow `nextPageToken`.

**What does that page contain?**
The address sets `fields=NCTId` and `countTotal=true`, so the JSON holds ids at `studies[].protocolSection.identificationModule.nctId` and the total at `totalCount`.

**May a sub-agent reformat registry values when it writes a trial record?**
No. The skill requires values to be copied exactly. Dates stay as the registry gives them, either YYYY-MM-DD or YYYY-MM. Status stays in upper case, as in RECRUITING or COMPLETED. Phases are written as a list such as `["PHASE2"]`.

**Which trials need full site details?**
Trials that are recruiting, not yet recruiting, enrolling by invitation or active keep every site's facility, city and country. The competitive-landscape tables are built from them.

**What happens when a needed fact cannot be found?**
The skill tells the sub-agent never to supply it from memory as though it came from a source. The sub-agent states what is missing in the gaps field. If a specific paper would settle the question, that paper also goes into paper_requests.